A logistics startup runs a route-planning agent on its own servers, and an engineer discovers that a contractor pasted the worker's key into a shared chat last week. No alert has arrived from Anthropic, so the team wonders whether silence means the key is still safe.

Silence proves nothing. With self-hosted sandboxes in Claude Managed Agents (beta), Anthropic can detect anomalous usage patterns, but it has no way of knowing that the environment service key was compromised. That key, `ANTHROPIC_ENVIRONMENT_KEY`, authorizes polling the environment's work queue and submitting results back to sessions.

Suspicion is reason enough to act: the team should revoke the key and generate a replacement immediately. The new key belongs in a secrets manager, not in environment files or sandbox images.